**Ticket to the infrastructure team: a TXT record for our Linked billing app**

*From:* the product Admin. *Needed by:* Monday, ahead of a submission late in the week.

We are about to publish our Linked billing app, which lets customers link their organizations so that Anthropic charges them for the Claude API requests we bill to them. It belongs to Claude Platform OAuth, a beta service that might not suit production use.

**Why this ticket comes early.** Publishing can require a DNS record showing that we control the app's domain, and DNS changes sometimes need as long as 48 hours to take effect. The checklist on the app's page in the Claude Console has a **Prove your domain** step, so I set the homepage there and copied the record without submitting anything.

**Which domain.** The prototype's homepage sat on our hosting provider's shared domain, which doesn't qualify. It now points to `https://www.example.com`, a domain we own. Our organization hasn't proven `example.com` before, so we need someone who can edit its DNS records. Please add the attached TXT record.

**What I do afterward.** I save any pending edits on the app's tabs and confirm that client authentication is set up, since the Console won't publish otherwise. Then I click **Submit for review**. The dialog box may show:

1. **Prove your domain**, where I click **Check** and, at **Proven**, **Continue**.
2. **Include your connectors**, for submitting connectors with the app's review; I'll read those rules before selecting any.
3. A checkbox for accepting terms. The Linked Billing Beta Terms appear there under the name Linked Billing Terms.

A second click on **Submit for review** sends the app to Anthropic.